Project sharing controls let a Claude Enterprise administrator turn off project sharing or turn off public projects. Projects are persistent workspaces in Claude that group conversations, hold uploaded reference files, and carry custom instructions. The controls can be applied at two scopes: to the whole organization, or by role, so that only members in certain roles are affected.